The Cloze MCP Server includes seven person tools, meaning tools whose names start with the prefix `person_`. Its Claude Marketplace listing, Cloze MCP, names them as `person_add`, `person_change`, `person_count`, `person_find`, `person_find_steps`, `person_tags` and `person_views`. Together they account for seven of the 20 tools that the server offers for Cloze Relationship Management.